A home-brewing assistant fields one recipe question at a time. Its developer has removed a loop that sent each completed reply to another model call for grading, and now hesitates over a different idea: letting the agent seek guidance while it is still working out a tricky fermentation problem. Does that sneak the same extra pass back in?

It does not. In Claude Managed Agents (beta), an advisor is something the agent consults mid-turn, and using one is a separate design choice that does not count as an extra pass over the answer.

The guidance against extra passes covers rosters of solvers, checkers, voters or auditors that redo or grade the same answer, plus client-side re-check loops, additional sessions or additional model calls. A one-question-at-a-time agent avoids those because each multiplies the cost of every answer. Whether to add an advisor is decided on its own.